# Comparison: three ways the self-hosted Agent Proxy treats a session's request

The destination of a Claude Code session's request determines how the self-hosted Agent Proxy handles it.

| Destination | Decrypted? | What happens |
| :- | :- | :- |
| Ordinary HTTP or HTTPS host | HTTPS is decrypted, on any port | A check goes to Anthropic before anything is forwarded |
| Anthropic API | Yes, but some connections can pass through undecrypted | Requests can be forwarded without a separate check |
| GitHub, with Anthropic-managed git | Yes | Each request goes to Anthropic whole |

**Ordinary hosts.** A check is a description of the request. The proxy sends it first and forwards allowed requests from your network.

**The Anthropic API.** Decrypted traffic includes model calls, claude.ai connector calls, and the session's transcript. On some routes, including model calls, the proxy redeems the runner's or session's token for the Anthropic token, which the API accepts directly. When a session's tokens also work without the proxy, as on a runner that registers directly, the proxy checks each API connection and can then pass it through without decryption.

**GitHub.** Anthropic-managed git is the git access that claude.ai sets up for a session. It applies on runners started with `--use-anthropic-git-proxy` or `CLAUDE_RUNNER_USE_GIT_PROXY=1`. The proxy relays requests for github.com and for GitHub's API, upload, and archive hosts, and Anthropic makes them as the session's GitHub identity. Requests to a GitHub Enterprise host that your organization registered with Claude can be relayed too, even if every repository in the session is on github.com. Any program that trusts the proxy's interception CA (the certificate authority it uses to decrypt sessions' requests) works with the relay, including `git` and `gh`.